**Q: Our GitHub Enterprise Cloud org only allows traffic from approved IP addresses, and Claude's Code Review can't seem to reach our repos. Do I have to track down Anthropic's IPs and enter them one at a time?**

You don't have to. When a GitHub Enterprise Cloud organization restricts access by IP address, the Claude GitHub App, which Code Review for Claude Code (Team and Enterprise plans) uses, may be unable to access your repositories.

The fix is to enable IP allow list inheritance for installed GitHub Apps in your GitHub enterprise settings. The Claude GitHub App registers its IP ranges, so turning on this setting allows access without manual configuration. Adding the ranges to your allow list by hand remains an alternative.